Access Transparency has two triggers on Claude Platform on AWS: turning on Enterprise Frontier Safeguards (EFS, in beta) for a workspace, and attaching a customer-managed key to a workspace. Either one starts recording Anthropic personnel access to covered data for that workspace, permanently. Claude Platform and Claude Models on Google Cloud (Anthropic managed) have a third trigger, which is turning off Anthropic Human Review for the workspace. Companies that offer EFS to their customers follow different Access Transparency rules, but only in the organization that carries their customers' traffic.